**Checking whether a Slack channel has been granted a repository in Claude Tag**

A GitHub repository can reach a Claude Tag channel by several routes. Someone may have added it directly on the channel's page, the channel may inherit it from its workspace or from the **Slack** page, or a bundle of access items that applies there may hold it. An admin doesn't have to inspect each route separately, because one view covers them all. Under **Claude's access** in the Claude Tag admin settings, open the **Channels** tab, pick the channel, and look for the repository in its **Claude's access** table.